Lena manages Claude Enterprise for a food delivery company. Sorting people by department works for almost everything, but the small payments team needs narrower connector access than the rest of engineering. She doesn't want to rebuild the whole structure around one team.

The hybrid pattern fits her case. It uses department groups for the everyday controls, plus a dedicated group carved out where the risk boundary sits, so each control lands on a group shaped for it. Companies that need a risk boundary typically end up here. Lena keeps one group per department and adds a payments group with its own role. She must keep those carved-out members out of the broad engineering group. A member of several groups gets the union of all their roles, and that union rule can't take a permission away.